Arjun wrote a script that starts Claude Code in the background with a freshly issued API key that had not been approved. After an upgrade, the script quit right away with an error. The line in question was:

```bash
claude --bare --bg
```

Claude Code 2.1.326 (November 16, 2026) changed how `--bare` sessions behaved on an unapproved API key, in two ways. Moving such a session to the background was refused in most setups. In addition, `claude --bare --bg` exited with an error if the background service lacked the key. Arjun therefore has two things to check: whether the API key has been approved, and whether the background service has that key. His script should also treat an error exit from this command as a real possibility, because it cannot assume that a background session started.